Published lists describe which Claude products fall inside or outside zero data retention (ZDR), and some entries reflect the present state, such as Claude for Excel being not currently ZDR-eligible. When the most current status of a product or API feature matters, two places give it. Refer to the terms of your contract, or contact your Anthropic account representative.